`bedrock-mantle:CallWithBearerToken` is the action named in the Deny statement that shuts long-term bearer tokens (Amazon Bedrock API keys) out of the `bedrock-mantle` endpoint, which serves Claude through the Messages API. The statement sets `Resource` to `*`. Its condition uses `StringEquals` to require that `bedrock-mantle:bearerTokenType` equals `LONG_TERM`. A token also works on `bedrock-runtime`, which needs a Deny statement of its own. The policy blocks using long-term tokens and doesn't block generating them.